A new pharmacist-trainer at a cosmetics maker insists that she finished a Claude course last month, but the company's skills board has no trace of it. She had signed up at home, logged in to her personal account.

The board reads `GET /v1/organizations/academy/enrollments`, and the Admin API lists only Claude Academy enrollments that belong to current members and count toward the organization. When a member enrolled on Claude Academy before bringing that course over from Skilljar, the former course site, the enrollment counts toward whichever organization or personal account they were signed in to at enrollment. Hers counts toward the personal account, so the company's list omits it. She can move the enrollment from her personal account to the organization; it then counts toward the organization. The same rule about current members explains why people who have left don't appear on the board.